A developer named Tomasz is wrapping his bank's framework-upgrade scripts in a Model Context Protocol (MCP) server. Small upgrades take minutes, big ones take hours, so he has written one tool that starts a job and another that fetches it.

That workaround motivated SEP-1686, the MCP Tasks proposal created 2025-10-20. It cited Amazon's code migration tools, whose jobs ranged from minutes to hours. Developers split each job into `create` and `get` tools, which forced models to manage state and poll again and again for completion.

The proposal replaced this with tasks, durable state machines that wrap a request. The requestor adds a `modelcontextprotocol.io/task` key with a `taskId` to `_meta`, then polls and collects the result later. SEP-1686 records the experimental feature in the `2025-11-25` specification; the draft specification moves tasks into the `io.modelcontextprotocol/tasks` extension (SEP-2663), and the current specification is authoritative.